Tomás maintains an internal tool for a property-management firm that has moved its agent workloads to AWS. His configuration file still holds `https://api.anthropic.com` as the host, and he needs to know what address to use when relabeling an agent's session through the AWS offering.

On Claude Platform on AWS, the Managed Agents Update Session endpoint (beta, called with POST) lives at this URL:

```
https://aws-external-anthropic.$AWS_REGION.api.aws/v1/sessions/$SESSION_ID
```

The AWS region is part of the hostname, placed between `aws-external-anthropic` and `api.aws`, so Tomás's configuration needs a region value to build the host. The path after the host, `/v1/sessions/$SESSION_ID`, is the same one used at `api.anthropic.com`, with `$SESSION_ID` holding the ID of the session to change. The host is not the only difference: requests on Claude Platform on AWS are authenticated with AWS SigV4 signing, and the example call carries an `anthropic-workspace-id` header.